If a Go service names a profile in code but has really been authenticating with an exported `ANTHROPIC_API_KEY` or `ANTHROPIC_AUTH_TOKEN`, upgrading the Anthropic Go SDK from v1 to v2 changes which Claude API credential it sends. Those two variables used to win. Under v2 (API version `2026-10-21`), the client takes its one credential option at face value and looks for no other in the environment or on disk:

```go
anthropic.NewClient(option.WithProfile("work"))
```

The three options affected are `option.WithConfig`, `option.WithProfile` and `option.WithFederationTokenProvider`.